**How to sort out the webhook keys in an existing Zoom project**

A developer who opens an existing Zoom webhook project may find variable names that differ from the ones expected. The environment-variable reference in the webhooks skill of the Zoom plugin, a partner-built Claude plugin in the anthropics/knowledge-work-plugins repository, supports the following steps.

1. **Look for the alias.** If the `.env` file contains `WEBHOOK_SECRET_TOKEN`, treat it as an alternate name. The plugin's reference describes it as the same secret token that `ZOOM_WEBHOOK_SECRET` holds, found in the same location.

2. **Look for the legacy key.** An entry named `ZOOM_VERIFICATION_TOKEN` is marked legacy only. It is used for legacy endpoint verification and comes from a legacy Marketplace field in older app configurations. For a current implementation, the reference says to prefer `ZOOM_WEBHOOK_SECRET`, also called the Secret Token.

3. **Fetch the Secret Token.** Open Zoom Marketplace, go to Event Subscriptions, and find Secret Token. That value belongs in `ZOOM_WEBHOOK_SECRET`, and it is also the value behind the alias from step 1. With a placeholder in place of the token, the entry looks like this:

```bash
ZOOM_WEBHOOK_SECRET=your_secret_token
```

4. **Store it on the server.** The plugin's reference advises keeping the webhook secret in server-side secret storage only. Since `WEBHOOK_SECRET_TOKEN` carries the same secret, that advice covers the token under either variable name.